**Review of a draft internal memo on Claude usage credits**

An operations lead at a company on a seat-based Enterprise plan drafted a memo about usage credits, which pay for Claude, Claude Cowork and Claude Code usage past a seat's included limit. The reviewer's comments follow each quoted line.

> "Finance must buy a block of credits before anyone can use them."

That describes Team plans, where Owners pre-purchase credits and manage them through spend limits. On our seat-based Enterprise plan, credits are billed at each month's end according to what was actually used during the billing period.

> "Spend can never go above the limit we set."

Please soften this. The system verifies that a member is within the limit before it allows a request or message, and it works out token consumption only once the request has been processed. A single request may land slightly over the limit. Requests that follow are blocked.

> "We have no way to see who relies on credits, so seat changes are guesswork."

The Spend limits by user section includes an MTD Spend column. Owners can use it to track each member's usage pattern and optimize who is assigned which seat.

> "Members can always ask for credits, and we cannot turn that off."

We can. Members of seat-based Enterprise plans can submit requests for usage credits, but an organization owner can toggle off the Usage credit requests setting to stop those submissions. The memo should state which way we decide to set it.